# Which Response Does the Zoom Plugin's Team Chat Webhook Handler Return?

The partner-built Zoom plugin for Claude gives a basic handler for Zoom Team Chat webhooks: an `app.post('/webhook', ...)` route that verifies the signature, pulls `event` and `payload` out of `req.body`, and dispatches with a `switch`. Three questions determine the outcome of any request.

**Does the signature check pass?** The route first calls `verifyZoomWebhookSignature(req)`. That function reads the secret from `ZOOM_VERIFICATION_TOKEN`, builds `v0:${timestamp}:${JSON.stringify(req.body)}` and signs it with `crypto.createHmac('sha256', secretToken).update(message).digest('hex')`. If `x-zm-signature` or `x-zm-request-timestamp` is absent, it throws 'Missing signature headers'; on a mismatch it throws 'Invalid webhook signature'. Both messages contain 'signature', so both end in HTTP 401:

```javascript
} catch (error) {
  if (error.message.includes('signature')) {
    return res.status(401).json({ error: 'Invalid webhook signature' });
  }
  return res.status(500).json({ error: error.message });
}
```

As the code shows, any other caught error yields HTTP 500 with its own message.

**Is the event supported?** In the JSON body, `event` states the type and `payload` holds event-specific fields such as `accountId`, `toJid` and `cmd`. The `switch` has five cases:

- `endpoint.url_validation`, at setup only, when the Bot Endpoint URL is configured or changed
- `bot_installed`, when the bot is added to an account
- `bot_notification`
- `interactive_message_actions`
- `app_deauthorized`, when the bot is removed from an account

**What if it is not?** An unsupported event is logged and still acknowledged:

```javascript
default:
  console.log('Unsupported event:', event);
  return res.status(200).json({ success: true });
```